**Right now my MCP server answers 401 for every auth problem. Is that acceptable?**

No, because the Model Context Protocol (MCP) authorization specification (version 2026-07-28, HTTP-based transports) says servers MUST return the status code that fits the authorization error. There are three:

- **401 Unauthorized:** authorization is required, or the token is invalid. Expired tokens also get 401.
- **403 Forbidden:** the scopes are invalid, or the permissions are insufficient.
- **400 Bad Request:** the authorization request is malformed.

So a request with no token gets 401, a caller whose valid token lacks the needed permission gets 403, and a badly formed authorization request gets 400.